**Q: Can I set up a self-hosted Managed Agents environment end to end in code, with no clicking around?**

Almost. Creating the environment works from the Python SDK (Claude Managed Agents is in beta):

```python
client = anthropic.Anthropic()

environment = client.beta.environments.create(
    name="self-hosted", config={"type": "self_hosted"}
)
print(environment.id)
```

The Claude Console route is equivalent: go to `platform.claude.com/environments`, click **Create environment**, and under **Hosting** select **Self-hosted**.

The manual step is the environment key, the credential that authenticates your worker to its queue on the Claude API. It can be generated only in the Console, even when the environment came from the API. Open the environment there and click **Generate environment key**, then export the key and the environment ID on the worker host.